**How do I see the actual API traffic from the Anthropic Terraform provider?**

Set the environment variable `TF_LOG_PROVIDER` to `DEBUG`. With that setting, the Anthropic Terraform provider logs every request and every response. This command turns logging on for one apply and saves it to a file:

```bash
TF_LOG_PROVIDER=DEBUG terraform apply 2> provider.log
```

The `2>` redirect writes standard error to `provider.log`. The provider redacts its own credentials and schema-marked sensitive fields in the logged requests and responses, but a secret can still show up elsewhere, so read the file before you send it to anyone.